**Runbook: first ten minutes after an MCP alert**

Scope: Claude Managed Agents (beta) sessions whose agent uses Model Context Protocol (MCP) servers, with credentials supplied from a vault (a registered collection of credentials).

1. **Ignore the successful create call.** Creating a session tests neither the connection to an MCP server nor the credential for it. Evidence of either problem arrives as a `session.error` event.

2. **Read the event.** `mcp_server_name` identifies the affected server (`mcpServerName` in Java and PHP, `McpServerName` in C#, `MCPServerName` in Go). A `retry_status` accompanies it.

3. **Branch on the error type.**
   - `mcp_authentication_failed_error` has three possible causes: the server refused the vault's credential, it demanded authentication when no credential matched, or refreshing an OAuth token failed.
   - `mcp_connection_failed_error` points to a network error, a timeout, an HTTP failure unrelated to authentication, or an MCP connector that your organization has disabled.

4. **Check the side operations.** While the connector is disabled in the Claude Console, validating a vault's MCP OAuth credential fails, and so does updating a session to add an MCP server. A failed validation during such a period therefore doesn't show that the credential is bad. The Console setting doesn't exist on Amazon Bedrock.

5. **Pick a containment step.** An unreachable server or a refused credential leaves the session alive and accepting input. You can hold back further interaction, trigger a credential rotation, or carry on without that server's tools.

6. **Watch for the retry.** The next attempt to connect comes when the session moves from `session.status_idle` to `session.status_running`.